An in-house IP counsel reading an AI-drafted memo on a proposed brand name wants to know whether every registration number in it is real. The `/ip-legal:clearance` trademark skill, part of Anthropic's claude-for-legal repository, addresses this with the instruction "Do not supplement silently." A USPTO registration number that Claude cites must come from the search that was actually run. When Claude describes a mark the user mentioned, it must say that the user mentioned it. The skill forbids inventing a registration or filling in a detail the record doesn't support. If the search returned no date for when a mark was first used, Claude is told not to guess and to write exactly "first-use date not available from search result". The memo is still a first pass for attorney review, not a clearance opinion.